**Q: I spotted `BAWS_ACCESS_KEY_ID` in the Claude Customer Support Agent setup. Is that a typo I should fix to `AWS_`?**

It is intentional, so leave it as written. The Claude Customer Support Agent quickstart in anthropics/claude-quickstarts puts a "B" in front of the AWS environment variable names on purpose, and the README links the reason to deployment. Configuration goes in a file called `.env.local` in the root directory, and it holds three variables:

```
ANTHROPIC_API_KEY=your_anthropic_api_key
BAWS_ACCESS_KEY_ID=your_aws_access_key
BAWS_SECRET_ACCESS_KEY=your_aws_secret_key
```

The first is your Claude API key. The other two are your AWS access key and AWS secret key, both under the `BAWS_` prefix.